**Q: Porting a `curl` script to `ant`. It set `anthropic-beta` by hand for session calls. What do I carry over?**

In the usual case, nothing. Commands in the `ant` CLI's `beta:` namespace, which holds Claude API resources that are in beta, send the appropriate `anthropic-beta` header for their resource automatically. This call is complete as written:

```bash
ant beta:sessions:events list --session-id session_01...
```

The CLI does have a `--beta <header>` flag, but its purpose is to override the default header. Reach for it only when you want something other than what `ant` would send, for example to opt into a different schema version. Otherwise, delete the header line from the ported script.